A plugin dependency in Claude Code is another plugin that your own plugin relies on. A typical case is a plugin whose MCP server or skill your plugin calls. Each dependency can carry a version constraint, which is a semantic-version range such as `^2.0` or `~2.1.0`. The plugin's author picks a range that they have tested against. The constraint is optional and is declared per dependency, so one plugin can constrain some of its dependencies and leave others open.